Progress updates are billed as output tokens. These notes, which Claude writes between tool calls, count at their full length, even though the text returned in the thinking block is a summary. Showing them makes no difference to the charge: on the Messages API, an app pays for them whether or not it displays them with the beta setting `thinking.display: "updates"`.